**No delete button for an Anthropic-hosted environment**

Looking for a way to delete an Anthropic-hosted Claude Code cloud environment turns up nothing in the environment dialog or on the admin page for environments; archiving is the action available there. Self-hosted environments are different, because they can be deleted by someone with the Owner role in a Team or Enterprise organization. The place to do that is the **Cloud environments** page in admin settings.